Buying a domain name can't be reversed, which worries the developer of a branding assistant whose subagent registers names through a custom tool. What if the server closes the call partway through?

With Claude Managed Agents async tools (`async_tools={"type": "enabled"}` at creation), a close writes an error result, but your own code keeps running. Track results and check before each step that can't be undone, as in this Python:

```python
closed: set[str] = set()

def note_result(event) -> None:
    if event.type == "user.custom_tool_result":
        closed.add(event.custom_tool_use_id)

def buy(call) -> None:
    if call.id not in closed:
        register_domain(call)  # your own code
```

For a subagent's call, a copy of the result usually reaches the primary thread's stream, sometimes before the call's own event. Don't start a call that already has a result or whose thread has terminated (`session.thread_status_terminated`). A self-hosted worker can still run a closed call, so the close doesn't prevent the action there.